Last week, while Marta was asking Claude about a regression for her psychology thesis, Claude offered to set up some research tools. She was busy and selected **Not now**. Today she wants them and isn't sure how to get back to the setup.

The offer was for Claude Science, a set of plugins and interactive viewers for analyzing data, searching the literature, and exploring results in a chat. Its setup has two entry points. One is the page claude.ai/science, where a user turns on Claude Science. The other is a chat, where Claude may offer to set it up when a question suits it or when the user asks for it.

Since Marta dismissed the earlier offer with **Not now**, her route is the page. She goes to claude.ai/science on her computer and turns on Claude Science.